It is late, and a tired analyst gives Claude a single swap for a pitch book: `$485M → $512M`. She has forgotten that a growth rate sits beside the revenue figure and that a market share claim appears four slides later.

The deck-refresh skill, from the pitch-agent plugin in Anthropic's anthropics/financial-services repository, is designed to catch such second-order effects. The change plan that Claude presents before editing includes a section for figures that may be derived from a changing value but aren't in the user's mapping. The skill's example:

```
FLAGGED — possibly derived, not in your mapping:
  Slide 3  — "+15% YoY" (growth rate — stale if base year didn't change?)
  Slide 7  — "12% market share" (was this computed from $485M / market size?)
```

With revenue changed, that growth rate is probably wrong. The instruction to Claude is "Flag it; don't silently fix it, don't silently leave it." The analyst then decides what happens to each one.